**Finding out how full a subagent's context was when it compacted**

To learn whether a Claude Code subagent compacted, and how many tokens it had used beforehand, read its transcript. Subagent transcripts are stored as `agent-{agentId}.jsonl` under `~/.claude/projects/{project}/{sessionId}/subagents/`, and compaction events are logged in them. Look for a record of this shape:

```json
{"type": "system", "subtype": "compact_boundary", "compactMetadata": {"trigger": "auto", "preTokens": 167189}}
```

The marker for the event is the `compact_boundary` subtype, and the pre-compaction token count is the `preTokens` field.